For a weekly engineering digest, a developer at an e-book publisher wants a text dump of every Claude ceiling the company has. She has begun sketching a loop that tracks page cursors by hand.

The Rate Limits API's list call in the Python SDK makes that loop unnecessary, because iterating over the result fetches more pages as needed. With an Admin API key in `ANTHROPIC_API_KEY`:

```python
client = anthropic.Anthropic()

rate_limits = client.organization.rate_limits.list()

for entry in rate_limits:
    print(entry.group.type, entry.models or "")
    for limit in entry.limits:
        print(f"  {limit.type}: {limit.value}")
```

Each entry is one rate limit group. `entry.group.type` says what kind of group it is, and `entry.models` may be empty, since only model groups list models. Every item in `entry.limits` has `limit.type`, the name of the limiter, and `limit.value`, the configured limit.